A manufacturing company's security lead has detailed records of every agent action, yet she still could not say whether today's activity looks like an attack. Anthropic's Zero Trust guide for AI agents explains the gap. Observability captures what agents do, while behavioral monitoring determines whether those actions are normal or suspicious. Logs and traces supply the data, but detecting compromise requires understanding baseline behavior and identifying deviations from it. The guide says effective monitoring moves from reactive investigation to proactive threat detection. As a starting point, its Foundation tier for baselines has teams manually document intended agent capabilities and access patterns, define boundaries that should trigger alerts, and update those definitions as agent functions evolve.